A greenhouse climate advisor lets growers pick among four Claude models, and its developer never sets effort. Reviewing the settings, she asks whether all four start from the same baseline.

They don't. Effort is the parameter that steers adaptive thinking, the mode in which the model chooses how much to think. On the Claude API, Claude Fable 5.2 defaults to `high`, while Claude Opus 5.6, Claude Sonnet 5.6 and Claude Haiku 5.5 default to `medium`. Leaving effort unset therefore puts Fable one setting apart from the others.

Thinking itself also differs slightly. Fable 5.2, Opus 5.6 and Sonnet 5.6 have adaptive thinking always on. Haiku 5.5 uses adaptive thinking as well, though it is not listed as always on. All four rely on this mode rather than the manual `budget_tokens` approach of earlier models such as Claude Opus 4.5.